**Multi-host Compose, certs from setup. Do extra hosts each run setup, or is there another way to get them the corrected value?**

They don't run setup. On a Claude Enterprise MCP tunnel with a setup-issued server certificate, you correct an added host's `.env`, store a connect token there if the ID is new, and copy the first host's certificate to it. The copy step applies the change.

- **Only an added host is wrong:** Skip removing the stored domain and running setup. Copy the certificate to that host alone.
- **Any other case:** Remove the stored domain, rerun setup, and apply the change on the first host. Then correct each host that you added from it, and copy the new certificate to those hosts.

Research preview tunnels need release 3.0.0 or later.